Before rolling out a data plugin to the analytics team, an IT administrator wants to see which actions it exposes to Claude for bringing data in and examining it. He asks for the tool names, spelled exactly.

The Rippit plugin, which gives Claude a data platform for bulk analysis of large datasets, provides these table and data tools:

```
list_data_sources
upload_csv
read_table
describe_table
describe_column
aggregate_table
pivot_table
```

It also provides two more tools, `get_report_guide` and `ping`. The names line up with what Rippit lets Claude do: bring in CSVs, return to saved tables, and aggregate and pivot results across millions of rows. These are part of the Rippit plugin's tool list on the Claude marketplace, which also has tools for worksheets and for conversations and quotes.